`AnthropicRolesNameTheirPurpose` is the second trust statement on every retained-data IAM role that the Enterprise Frontier Safeguards (EFS) Terraform file creates for a customer-held Amazon S3 bucket. It permits `sts:SetSourceIdentity` when `aws:PrincipalOrgID` is Anthropic's AWS organization, `aws:PrincipalArn` matches `anthropic-storage-broker-*` in Anthropic's AWS account, and `sts:SourceIdentity` is among the values listed for that role. It does not test the external ID. Its companion, `AnthropicRolesAssumeWithExternalIdAndPurpose`, governs `sts:AssumeRole` and applies those three tests plus a fourth: `sts:ExternalId` must equal the bucket's external ID.